Audit logs that support recordkeeping are the feature behind Anthropic's plan advice for registered investment advisers. A firm of this kind that wants to adopt the Claude for Financial Advisors plugin, which bundles advisor skills and connectors into a single install, is pointed toward the plan that includes those logs. According to Anthropic's recommendation, that plan is Enterprise.